Growth of 2.5 million users in a first year across Latin America, over 90% positive user feedback, and hundreds of thousands of messages handled per hour: Anthropic's customer case study attributes these figures to one AI assistant built with Claude on Google Cloud. The product is Zapia, which BrainLogic launched to help Latin American consumers shop and get support through messaging apps like WhatsApp.